**Paths for Poll for Work, Acknowledge Work and Record Heartbeat**

In the Claude API's beta Environments Work endpoints, Poll for Work is a GET request scoped to the environment, while Acknowledge Work and Record Heartbeat are POST requests that name a particular work item through `{work_id}`:

```
GET  /v1/environments/{environment_id}/work/poll
POST /v1/environments/{environment_id}/work/{work_id}/ack
POST /v1/environments/{environment_id}/work/{work_id}/heartbeat
```

The pre-built environment worker in the SDKs and CLI calls these three automatically, so developers do not need to invoke them directly.